**Comparison: the Runway Dev MCP's stated abilities and its tool names**

The Claude marketplace listing for the Runway Dev plugin describes the Runway Dev MCP, the component that connects a coding agent to a Runway Dev account, in two ways: as a set of abilities and as a list of tool names. The table pairs each ability with the tools whose names match it.

| Stated ability | Tools with matching names |
|---|---|
| Inspect the models a project can use, including input limits and prices | `list_models` |
| Manage Model Router configurations | `list_model_routers`, `get_model_router`, `create_model_router`, `update_model_router`, `delete_model_router` |
| Manage live-avatar resources | `list_avatars`, `get_avatar`, `update_avatar`, `delete_avatar` |
| Inspect recorded task-routing decisions | `get_task_routing` |
| Read available task error details | `get_task` |

Five more tools have avatar in their names and deal with avatar knowledge documents: `list_avatar_knowledge_documents`, `get_avatar_knowledge_document`, `create_avatar_knowledge_document`, `update_avatar_knowledge_document` and `delete_avatar_knowledge_document`. Model Routers and avatar knowledge documents each have a create tool in the list, whereas avatars themselves have only get, list, update and delete tools.

Four tools remain outside the table because the description of abilities does not mention them directly. They are `list_projects`, `get_credit_balance`, `get_workflows_setup_guide` and `whoami`.

The wording of the abilities carries limits. Models and routing decisions are inspected and error details are read, while "manage" applies to Model Router configurations and live-avatar resources. The routing decisions are those that were recorded, and the error details are those that are available for the task.